EFS eligibility is established when a platform onboards a customer, because Enterprise Frontier Safeguards (EFS) isn't open to every customer a platform serves Claude to. If Anthropic approved the platform's criteria in writing, the platform applies those criteria before anything else and records three things: the criteria, the date and the result. For a customer who falls short of the criteria, the platform also checks Anthropic's eligibility list.